**Q: I've been burned before by assuming a sample app or wrapper matches the real SDK. Am I right that with Zoom's iOS Meeting SDK I should check the actual API list before trusting them?**

Yes. The partner-built Zoom plugin in Anthropic's knowledge-work-plugins repository gives that advice on its "Meeting SDK (iOS) Pointers" page, `references/ios.md` in the meeting-sdk skill. It says to use `../ios/references/ios-reference-map.md` "to confirm current API surface before assuming wrapper/sample parity." The API surface is the set of calls the iOS Meeting SDK currently exposes, and parity means a wrapper or a sample offering the same things. Look up what you need in `ios-reference-map.md` first, and only then rely on a wrapper or sample matching it.